# Design note: recording `anthropic` as a project dependency

**Context.** A Python service that drafts product descriptions is adding calls to Claude. This note records what the new dependency is, what it needs and the terms it comes under.

**Dependency.** The service will use the Anthropic SDK for Python, whose purpose is to provide Python applications with access to the Claude API. The package comes from PyPI, where it is listed as `anthropic`, and the build adds it with one command:

```sh
pip install anthropic
```

**Runtime.** Every environment that runs the service must have Python 3.10 or a later version, since that is the lowest version the SDK accepts.

**License.** The Apache License, Version 2.0 applies to the SDK, and its text is in the `LICENSE` file of the anthropics/anthropic-sdk-python repository. The project used the MIT License earlier, and two groups of code keep it. The first is any version released before the license changed. The second is third-party contributions that were merged before the change. The MIT text for both is in `LICENSE-MIT`.

**What to write in the dependency record.** An entry saying only "Apache 2.0" would omit the exceptions, and an entry saying only "MIT" would describe the older releases. The record therefore reads: "Anthropic SDK for Python (`anthropic`), Apache License, Version 2.0; releases and third-party contributions that predate the change from MIT remain under the MIT License."